Every time Wen adjusts the wording of her weekly-summary operation, she stops and restarts the server behind her email assistant. Twenty restarts into the afternoon, she wants edits to be picked up while the server runs.

The Actions Specification (v2) of the email-agent demo in the anthropics/claude-agent-sdk-demos repository provides `watchTemplates(onChange)` on the TypeScript `ActionsManager` class. It watches `agent/custom_scripts/actions`, the folder of action templates (files that define one-click operations), using `watch` from `fs/promises`:

```typescript
const watcher = watch(this.actionsDir);

for await (const event of watcher) {
  if (event.filename?.endsWith(".ts")) {
    console.log(`Action template ${event.eventType}: ${event.filename}`);
    const templates = await this.loadAllTemplates();
    onChange(templates);
  }
}
```

Any event for a `.ts` file reloads all templates with `loadAllTemplates()`, not just the changed file. The new list of template configs goes to the `onChange` callback, where Wen can update whatever displays the available operations.